August 10, 2026 turned an introductory rate into a standard one: $2 / $10 USD per million tokens (MTok). The model sold at that price had launched on the Claude API on June 30, 2026, supporting up to 128k output tokens and a 1M token context window. It was Claude Sonnet 5, which requests select with the model ID `claude-sonnet-5`.